**Spend limits and codebase size in Claude Code**

Spend limits can be set before Claude Code is rolled out more widely. They are relevant to monorepos and large codebases because the size of a codebase affects token usage. As a repository grows, defaults tuned for smaller projects can fill the context window with instructions and file reads unrelated to the task, which costs tokens. The Claude Code guide "Manage costs effectively" explains both the effect of codebase size on token usage and how to set the limits.